**Delivery deduplication in the Daytona webhook**

The claude-quickstarts Daytona webhook app, `daytona_webhook.py`, deduplicates deliveries on the event ID in its process memory, tracking "handled" and "in flight" separately. A retry that arrives in the middle of a queue drain gets a 503, and the retry of a delivery that raised is processed from scratch. With several workers running, a retry may land on another one. Nothing depends on the deduplication, because claiming a work item is atomic on the server and a session's sandbox is get-or-create.